Who the content is for helps tell two features apart. A note written for the human following a Claude Sonnet 5.6 agent, saying what turned up and what happens next, is a progress update and isn't reasoning; the Messages API shows it under the `thinking-display-updates-2026-08-18` beta. Reasoning that Claude does between tool calls is interleaved thinking. Neither excludes the other, so a single response may include just one of them or both.